`claude_desktop_config.json` is where you register Claude Code as an MCP server for Claude Desktop. The entry below is named `claude-code`, uses the `stdio` type, and launches `claude mcp serve` by passing `mcp` and `serve` as arguments to the `claude` command:

```json
{
  "mcpServers": {
    "claude-code": {
      "type": "stdio",
      "command": "claude",
      "args": ["mcp", "serve"],
      "env": {}
    }
  }
}
```

The server exposes only Claude Code's tools, which leaves user confirmation of individual tool calls to the client.